**`/btw` and Focus view in the Claude Code VS Code extension**

`/btw`, followed by your question in the prompt box, asks Claude a side question without adding to the conversation. For example:

```text
/btw what does this error code mean?
```

**Focus view** changes how the conversation is displayed by collapsing tool calls, results, and thinking into rows that you can expand. Type `/` in the prompt box and select **Focus view** to use it.